**How do I render each part of a streamed reply in its own panel?**

My app streams Claude API responses in Python, and a reply can contain both text and a tool call. I need signals for opening a panel, filling it, and closing it.

**Answer:** Each such part is a content block, and three events track its life. `content_block_start` fires when a new block, such as text or `tool_use`, begins. `content_block_delta` delivers an incremental update for each token or chunk. `content_block_stop` fires when the block finishes. Inside a `with client.messages.stream(...) as stream:` block, the mapping looks like this:

```python
for event in stream:
    if event.type == "content_block_start":
        print(f"\n[open {event.content_block.type}]")
    elif event.type == "content_block_delta":
        if event.delta.type == "text_delta":
            print(event.delta.text, end="", flush=True)
    elif event.type == "content_block_stop":
        print("\n[close]")
```